**Resending the same retrieved document on every request**

*We've run RAG on the Claude API for a while, and one long user guide goes out as a search result in request after request. Can it be reused, and would that cost us citations?*

Use prompt caching, which stores content for reuse across requests and lowers cost and latency on the repeats. Put `cache_control` directly on the `search_result` block. It goes at the same level as `citations`, so one block can carry both settings:

```json
{
  "type": "search_result",
  "source": "https://docs.company.com/guide",
  "title": "User Guide",
  "content": [{ "type": "text", "text": "..." }],
  "citations": { "enabled": true },
  "cache_control": { "type": "ephemeral" }
}
```

Prompt caching has requirements of its own, including minimum cacheable lengths, so check that your content meets them.